The Bitly plugin for Claude handles QR Codes as well as links, and it includes five tools for them. Their names are `create_qr_code`, `get_qr_code`, `get_qr_code_image`, `update_qr_code` and `get_group_qr_codes`. The plugin's Claude marketplace listing shows these five in its tool list and says that QR Codes can be created, tracked and managed directly from Claude.